How does a Claude Managed Agents session authenticate to an MCP (Model Context Protocol) server when the agent definition holds no auth? The URL is the link: a stored credential belongs to a single MCP server URL, and Anthropic pairs credentials with servers on that basis. Those credentials live in a vault, which the session create request attaches alongside the agent and the environment, as in `{"agent": "agent_abc123", "environment_id": "env_abc123", "vault_ids": ["vlt_abc123"]}`. The attaching field is `vault_ids`.